**Q: Getting `AADSTS7000218` from the local Microsoft 365 connector in Claude Desktop on 3P. Fix?**

Check **Allow public client flows** on the connector's Microsoft Entra app. With it set to No, brokered silent token acquisition fails with `AADSTS7000218`. Under **Authentication**, open the **Settings** tab, find the control under **Web and SPA settings**, set it to **Yes**, and select **Save**. Older versions of the portal place it under **Advanced settings**.

Pair that setting with protection against device-code phishing: apply a tenant Conditional Access policy that blocks the device-code authentication flow. Scope the policy to All resources, not to this app registration.